The team behind a travel-booking assistant planned its Claude upgrade as a one-line change: replace the old model name in the config file, leave everything else alone, and deploy.

That plan skips two jobs. First, changing only the model ID can cause errors, so the team should work through the migration guide for the model it is moving to. Claude Platform publishes these under Migration guides.

Second, the team should test effort again. The `effort` parameter governs how much thinking, tool calling, and self-verification the model does. Both the default level and the amount of thinking at each level can differ between models. Claude Opus 5 defaults to `high`, for example, while Claude Opus 5.5 defaults to `medium`. A level tuned on the old model therefore needs rechecking. The team runs two or three levels on sample booking requests with the new model and compares score and cost.